**The `compatibility` section of an MCPB manifest**

The `compatibility` section of `manifest.json` is where an MCP Bundle (MCPB, a local MCP server packaged as a `.mcpb` file) specifies its supported platforms. Claude Desktop runs on two of them: macOS, identified as `darwin`, and Windows, identified as `win32`. Developers should test the bundle on both platforms, even when they primarily develop on only one.